When reviewing a federation rule or pod spec for Claude API Workload Identity Federation (WIF), a misplaced ID can be spotted by its format. A UUID is the organization ID and goes in `ANTHROPIC_ORGANIZATION_ID`. A workspace ID begins with `wrkspc_`, an Anthropic service account ID with `svac_`, and a federation rule ID with `fdrl_`. The federation issuer that a rule refers to has an ID beginning with `fdis_`, and the rule stores it in `issuer_id`.

```json
{ "issuer_id": "fdis_...", "workspace_id": "wrkspc_..." }
```